**Five common mistakes with raw schemas in the Anthropic Python SDK**

Claude structured outputs make a response conform to a JSON schema passed in `output_config.format`. Python code that supplies the schema as a plain dict can go wrong in the places below.

**1. Closing only the outer object.** `additionalProperties` must be `False` on every object in the schema, nested ones included.

**2. Leaving in things that don't belong.** Unsupported features make the API answer with a 400 error. Keywords foreign to JSON Schema also have to go, and `nullable` from OpenAPI is one of them.

**3. Rewriting constraints by hand.** `transform_schema()`, part of the `anthropic` package, takes constraints the API doesn't support and moves them into field descriptions. A raw schema and a Pydantic model are both valid inputs. Run it first, then send the result.

**4. Expecting `transform_schema()` to call Claude.** It hands back the transformed schema and stops, which gives you room to edit. `client.messages.parse()` is the method that sends a transformed schema.

**5. Treating the response as a dict.** With `client.messages.create()`, the JSON is a string inside a text content block, and decoding it is your job.

This function handles items 3 to 5 for a schema that is already clean on items 1 and 2:

```python
import json
import anthropic
from anthropic import transform_schema

client = anthropic.Anthropic()

def extract(raw_schema, prompt):
    schema = transform_schema(raw_schema)  # returned, not sent
    response = client.messages.create(
        model="claude-opus-5-6",
        max_tokens=1024,
        messages=[{"role": "user", "content": prompt}],
        output_config={"format": {"type": "json_schema", "schema": schema}},
    )
    text = next(block.text for block in response.content if block.type == "text")
    return json.loads(text)
```

The `next(...)` expression selects the first block whose `type` is `"text"`, and `json.loads()` turns that string into a dict.